**Getting the token count for MCP server instructions (TypeScript Agent SDK)**

To see how many tokens a session spends on the usage notes that connected MCP servers provide, ask the Query object from `query()` for its context usage and search the category rows by identifier. A session in which no connected server supplies instructions has no such row, and the search yields `undefined`. With Agent SDK v0.3.304 or later for TypeScript, the identifier to look for is `mcp_instructions`:

```typescript
// q is the Query object that query() returned
const usage = await q.getContextUsage();
const row = usage.categories.find((c) => c.id === "mcp_instructions");
console.log(row?.tokens);
```